**Q: Our agent has always saved its notes just before old tool results get cleared, because the model is warned first. Can I count on that with Claude Opus 5.6?**

No. Context editing, the beta feature that clears tool results from a conversation, gives an advance warning to Claude 5.5 and earlier models. Claude Opus 5.6 receives no such warning.

Test whether your agent on Claude Opus 5.6 still saves the results it needs before they're cleared. The memory tool is one way for it to store them. If the agent doesn't save them in time, find the tools that return those results and list them in the `exclude_tools` option. Run this check whether you're migrating from an earlier Opus model, such as Claude Opus 5.5, or from Claude Sonnet 5.5 or 5.